**Q: Who leads transport work on the MCP roadmap, and what's the goal?**

Core Maintainers Kurtis Van Gent and Nick Cooper are responsible for HTTP-Native Transport Unification and Hardening, the second priority area in the Model Context Protocol (MCP) roadmap updated 2026-11-16. The goal is one transport model, with standard HTTP practice on top of it, in place of a situation where SDKs maintain two transport pipelines. Two deliverables are prioritized for the roadmap period, HTTP over stdio and caching, and both belong to the Transports Working Group. Anyone interested in contributing can reach the two maintainers on Discord. These are priorities that may shift, not firm commitments.